**Q: Once I deploy Renewal Watcher it'll just run every week automatically, yeah? And is weekly even right for a small team like ours?**

Weekly is the default cadence, but deployment alone won't make it run on a schedule. The Renewal Watcher cookbook in anthropics/claude-for-legal, a Managed Agent template that scans a contract repository for renewal and cancel-by deadlines, does not schedule itself. The cadence lives in the deploying team's own workflow engine, so the schedule has to be set up there. On frequency, the README says that small teams can run it monthly, while high-volume teams should run it daily.